**Forum thread: "Added mail settings, now my Managed Agents server log is full of errors"**

**Question.** I run Claude Managed Agents self-hosted and want risk detection to email me about flagged sessions. I pasted a new `mail` section at the end of my settings file, below an older `mail` section. The new one has `mail.port` set to `465` and a `mail.username`. I haven't put the password anywhere yet. What do I need to change?

**Accepted answer.** Your description matches three known settings errors.

1. The pasted block gives the file two sections with the same name, which is what `a key is written twice` reports. Merge the old and new `mail` sections so that one remains.
2. Port `465` causes `mail.port: 465 is a port for TLS from the first byte`. Set `mail.port` to `587`.
3. A user name with no password gives you `mail.username is set and the mail password is not`. The password belongs in the `CMA_MAIL__PASSWORD` environment variable, so set it there, or remove `mail.username`. Take care during the merge, because the reverse is also an error. If the variable is set and the user name gets lost, the log says `the CMA_MAIL__PASSWORD environment variable is set and mail.username is not`, and you either restore `mail.username` or remove the variable.

Restart the server once the edits are in.

**Follow-up from the asker.** Those are gone. Now I see `the server answered 535`.

**Reply.** That `535` is your mail server's answer, and it's about the credentials. One of the two values needs fixing: `mail.username` or the password. Correct it and restart again.